An interface liability, a hydrophobic free face, a self-association hit and a failed monomer refold are the four findings that should cause binder candidates to be dropped or redesigned while a run is still under way. Evidence that this happened is a non-empty "set aside" section in the validation dossier and a report that records those decisions. A dossier that Claude composed only once the final selection was made should disclose that. These expectations come from the Binder Gauntlet guide in Anthropic's `anthropics/life-sciences` repository.